The Claude Customer Support Agent quickstart, part of Anthropic's anthropics/claude-quickstarts repository, requires Node.js 20 or later. The app uses the Anthropic TypeScript SDK, whose package name is `@anthropic-ai/sdk`, at version v1.x. Its README states both points alongside the step that installs the project's dependencies:

```
npm install
```